Credentials that went missing or changed during a rollback of self-hosted Claude Managed Agents are replaced when the destination release has workload authorization grants, the beta feature that obtains OAuth access tokens for agents. Follow the normal access procedure: the MCP server is declared on the agent with no `auth` field, the authorization server allows the agent's ID, a vault holds a `wag` credential, and the response is checked for the scope or tenant that was sent. On the server side, the operator also sets `agent_identity.wag`.